**One slow job shouldn't freeze the fast ones**

A restaurant group's back-office assistant can reconcile a month of stock or list the group's branches. Once a reconciliation starts, even the branch list has to wait for it.

Async tools on the Claude Messages API remove the queue, on models that support them. The slow call is answered at once with `"status": "running"`, and quick tools get final results meanwhile. Anthropic's Python example has the same pair: `run_tests` gets a running result as soon as the tests start, and `list_packages` gets its final result, "api, web", immediately, even while tests are running.

```python
# First result for run_tests, after the work goes to a background thread
{
    "type": "tool_result",
    "tool_use_id": tool_use_id,
    "content": f"Started the tests of {package}. They are still running.",
    "status": "running",
}

# Final result for list_packages
{"type": "tool_result", "tool_use_id": call.id, "content": "api, web"}
```

The reconciliation follows the first shape, and the branch list follows the second.